**Q: How should I read a vendor's clauses on training and on keeping our prompts private, going by claude-for-legal's vendor-ai-review skill?**

The skill, part of the ai-governance-legal plugin in Anthropic's claude-for-legal repository, treats these as two separate terms.

For training on your data, it asks whether the vendor uses your inputs to train, fine-tune or improve models. It also asks whether the contract contains an explicit opt-out or prohibition, and whether training is opt-in or opt-out by default.

For confidentiality of inputs, the question is whether your prompts, documents and data are confidential. The skill then looks for exceptions, specifically any "quality review" or human-review carveouts that would let the vendor's staff read your inputs.